`GET /api/v2/statements/{handle}` polls the status of a Snowflake SQL API v2 statement or fetches its results. It takes `partition`, a 0-indexed integer that can be omitted for partition 0, and `requestId` as query parameters. The snowflake-api skill's reference in Anthropic's claude-tag-plugins repository lists four responses: `200` with data, `202` while the statement is still running, `422` if it failed, and `404` if the handle is unknown or expired.